A portfolio manager wants to see how a software company's numbers look in good, middling and bad outcomes, and he asks where that comparison sits in the workbook his analyst is preparing. The analyst is using Task 2 of the initiating-coverage skill from Anthropic's financial-services repository, which builds an Excel financial model with six essential tabs:

1. Revenue Model
2. Income Statement
3. Cash Flow Statement
4. Balance Sheet
5. Scenarios
6. DCF Inputs

His answer is on the Scenarios tab, a Bull/Base/Bear comparison table in which each of the three scenarios uses different parameters. The DCF Inputs tab holds the inputs for discounted cash flow analysis and is prepared for the Task 3 valuation, which is a separate request. The skill tells Claude to build all six tabs in full detail and skip none of them.